An integration developer connects an internal inventory service to Claude Desktop as a managed MCP server, listed by administrators in `managedMcpServers`. The entry uses a `headersHelper` to fetch short-lived credentials. Her helper is slow, and she wants it to start renewing earlier so a fresh credential is ready well before the old one runs out.

The subfield for this is `managedMcpServers[].headersHelperRefreshBufferSec`, an integer that Claude Desktop added in v1.21459.0 (2026-07-14). It sets how many seconds before credential expiry the `headersHelper` re-runs, and its default is 60. A larger number triggers the re-run earlier.

To give the helper three minutes of lead time instead of one, she adds this field to the inventory server's entry, next to its `headersHelper`:

```json
"headersHelperRefreshBufferSec": 180
```